The IT administrator for a chain of veterinary clinics has a request from the office managers: they want Claude available in their spreadsheets, slides, documents and mail. She has to find out where the software comes from and which tool she uses to roll it out.

Anthropic delivers these as four add-ins: Claude for Excel, Claude for PowerPoint, Claude for Word and Claude for Outlook. According to Anthropic, admins deploy the add-ins from Microsoft AppSource through the Microsoft admin center. Microsoft AppSource is where the add-ins come from, and the Microsoft admin center is where the deployment is carried out.

For her rollout, that means working in the Microsoft admin center and taking the add-ins from Microsoft AppSource. The office managers can be Mac or Windows users, and they need to be on a paid Claude plan.